The technical lead at a small logistics startup has an agent prototype that works on her laptop. Her company already runs its systems on Google Cloud, and she wants to know whether she can use Anthropic's models there when the prototype becomes a real service.

Claude on Google Cloud is the offering that fits her case. It lets a team run Anthropic's Claude models with Google Cloud's infrastructure, governance, and scaling. Anthropic presents it as a way to build advanced AI agents and says that these three things are what a team needs to go from prototype to production faster. Anthropic's Claude on Google Cloud page has a "Get started" link and a link to the API docs, and it also points to a complimentary certification course that covers deployment from setup to production.